A document search company has a long-standing arrangement with Anthropic, Legacy Zero Data Retention (ZDR), and now wants safety data kept in its own bucket. An engineer wonders whether existing workspaces can switch or must be rebuilt.

Customer-owned storage in Enterprise Frontier Safeguards (EFS, in beta) has two routes. Through the Admin API, attaching the bucket to a workspace on Legacy ZDR moves that workspace to EFS. If the request fails and its `message` says the workspace can't move to your own storage, create a workspace with the bucket already attached, by sending the same `inference_data_privacy` settings in a Create Workspace request.

In the Claude Console on Claude Platform on AWS, an organization with Legacy ZDR uses a new workspace. Select the **Enterprise Frontier Safeguards** card and the bucket while creating it.